`path_pattern_count` is a field of the Claude Tag Activity Feed events `ccr_agent_proxy_rule_created` and `ccr_agent_proxy_rule_updated`. It holds the number of path patterns that a domain entry has after the change. The field is only a count, and no rule event holds the text of a path pattern or path prefix. Both events are recorded for changes in claude.ai and through the Claude Tag API, which is in beta and available to Claude Enterprise organizations only.